Searching, fetching, creating and updating products in a Shopify store from Claude map to tools named `search_products`, `get-product`, `create-product` and `update-product`. A fifth product tool, `bulk-update-product-status`, is named for changing product status in bulk, and `upload-image` is named for uploading images. All six are among the 24 tools listed for the Shopify plugin in the Claude marketplace.